Amara, a staff engineer at a logistics company, has a blank set of translation rules in front of her, full of bracketed placeholders. She would like to see what a finished one looks like on a large, real project before she commits to filling hers in.

The Claude Code Migration Kit's `templates/RULEBOOK.md` points her to Bun's PORTING.md, the 576-line rulebook for Bun's Zig→Rust port, as a filled-in example at production scale. The template's shape is that document, generalized. The kit links to it at this commit:

```
https://github.com/oven-sh/bun/commit/46d3bc29f270fa881dd5730ef1549e88407701a5
```

The kit's README describes Bun's port as 1M+ lines and says its "prompt" was that 576-line rulebook plus a one-sentence kickoff. Amara can read PORTING.md next to the template to see what a completed rulebook looks like.